How can a podcast-production assistant print Claude's words as they are written, let tools run automatically, and still inspect each finished reply? Its developer assumed live output meant writing the tool loop from scratch.

The beta tool runner in the TypeScript SDK, which executes tools and continues the conversation, accepts `stream: true`. Every pass of the outer `for await` then hands over a message stream covering a single turn. Loop over that stream for events, then await `finalMessage()` to get the assembled message.

```typescript
const runner = client.beta.messages.toolRunner({
  model: "claude-opus-5-6",
  max_tokens: 64000,
  tools: [findEpisode],
  messages: [{ role: "user", content: "Which episodes covered beekeeping?" }],
  stream: true,
});

for await (const messageStream of runner) {
  for await (const event of messageStream) {
    if (event.type === "content_block_delta" && event.delta.type === "text_delta") {
      process.stdout.write(event.delta.text);
    }
  }
  const message = await messageStream.finalMessage();
  console.log(message.stop_reason);
}
```

Here `findEpisode` is the app's own tool. Check `stop_reason` on each message before letting the runner continue.